`agent.stream` is a span in the OpenTelemetry audit trail that Claude for Excel, PowerPoint, Word and Outlook (the Claude for M365 add-in) sends to a custom collector. Each one stands for a single model API call of the main conversation. Its SpanKind is `CLIENT`, and its parent is `agent.query`, the root span of a user turn. Model requests that tools make by themselves appear as `agent.subagent_stream` instead. Certain other requests, such as the check of a memory before it is saved, produce no span. Custom collectors are available to Claude Enterprise organizations and to direct-provider deployments on Amazon Bedrock, Google Cloud Vertex AI, Microsoft Foundry, or an LLM gateway.